**What changes in pagination when I list Agent Skills or their versions without the `skills-2025-10-02` header?**

Three things change in the Claude Skills API. First, the response shape: the beta returns `{ data, has_more, next_page }`, while the current API returns `{ data, next_page }` with no `has_more`, so a loop that tests that field needs rewriting. The `limit` parameter accepts 1 to 1,000 and defaults to 20.

Second, the order of a versions list flips. The beta lists the oldest version first, and the current API lists the newest first, with a default `limit` of 20.

Third, page cursors don't carry over. A cursor issued under one shape is not valid on the other, so restart any in-progress listing after you remove the header.